Something is off in Dmitri's Python recipe-planning app. Claude on Amazon Bedrock sends one call that bundles several function requests, and his handler forwards each request's inputs unchanged. His functions expect a dictionary and get a piece of text instead.

The bundling comes from a batch tool, a developer-defined tool named `batch_tool` that invokes multiple other tools. In its schema, each invocation's `arguments` field has the type `string` and is described as "The arguments to the tool, encoded as a JSON string". It is not an object, so the handler has to decode it with `json.loads` before passing it to the target tool:

```python
for invocation in tool_input["invocations"]:
    tool_name = invocation["name"]
    args = json.loads(invocation["arguments"])

    tool_output = run_tool(tool_name, args)
```

Here `tool_input` is the input Claude sent to `batch_tool`, and `run_tool` is Dmitri's existing function that runs a tool by name. The `name` field is a plain string and is used as it arrives.